**Can someone at my company cut off my Claude account? I assumed only Anthropic could do that.**

Yes, if the account belongs to your organization's Claude for Work plan, either Team or Enterprise. The organization's designated Primary Owner can remove a member's access to the Claude for Work plan account if necessary.

The Primary Owner is the person who manages each member's Work account and all the data associated with it, and removing access is one of that role's abilities. Your organization may also have internal policies on how its Claude for Work plan is used, and the Primary Owner is the one to ask for guidance on them.